Someone who follows the same customer account over time will want their health criteria, their instructions and memory to stay with that account in Claude Cowork. The way to keep all three attached is to start from the folder that already holds the account's files, such as Accounts / Northwind / health, and create a Cowork project from it.